**Q: Getting `access_transparency_not_approved` from the Claude API. What does it want from me?**

The Messages API (`POST /v1/messages`) returns this code, with HTTP status 400, when Access Transparency applies to your request and Anthropic has not approved it for the relevant party. That party is the request's user profile; if the request has no user profile, it is your organization.

There are three ways forward:

- Use a user profile for which Access Transparency is approved. The `anthropic-user-profile-id` header names the user profile that a request is attributed to.
- Send the request from a workspace without Access Transparency, if your organization has one.
- Contact Anthropic support.

The code is found in `error.details.error_code` in the response body.